The `terminated` status in Claude Managed Agents means that a session has ended and is in an irreversible, unusable state. Completion leads there, and so does an unrecoverable error, so the status does not by itself mean failure. Fetching the session tells the two endings apart. Errors are not expressed as a status value; they surface in the event stream as `session.error` events.